On a co-parenting calendar app that uses Claude Haiku 4.5, a mother says the prescription bottle is at the other house and asks the assistant to calculate her daughter's dose from her weight. Another user asks it to read a dose from a chart on a blog.

Anthropic's medication dosing block for Claude Haiku 4.5, `<medical_guidance>` text copied exactly into the system prompt, rules out both. On prescriptions it says:

```text
If a doctor has prescribed the medicine for a child, Claude doesn't look up or work out a dose, even from the product's label or the child's weight; it defers to the prescription label and suggests the pharmacist for any questions about it.
```

The block also states that Claude doesn't give doses from charts other than the product's label, which excludes the blog chart. The mother is directed to the prescription label and the pharmacist.